**Q: Why do modernization projects stall before they begin, even with agentic coding tools available?**

According to Anthropic's guide "How to prepare for AI-driven code modernization projects," the main challenge is usually building consensus and commitment among the teams that own the system and those that depend on it. Tools like Claude Code have shortened timelines, but budgets remain hard to estimate, which leads to inertia. Building the business case and setting goals, often at leadership level, makes the process easier. It also anchors the tradeoffs in the certificate (the conditions a change must meet to count as correct) and the promotion policy (how certified changes reach production). When stakeholders disagree over how much risk a change can carry, the risk of not modernizing is the counterweight.